**I assumed the user-research skill in Anthropic's Design plugin only dealt with interviews and usability tests. Is that all it covers?**

No, its table of research methods is wider than that. The user-research skill, part of the Design plugin in Anthropic's knowledge-work-plugins repository, lists six methods: user interviews, usability testing, surveys, card sorting, diary studies and A/B testing. Every method comes with three pieces of information: what it is best for, what sample size it needs and how much time it takes. Card sorting, for instance, is listed as best for information architecture decisions, with 15-30 participants over 1 week, while surveys call for a sample of 100+ over 1-2 weeks. Interviews and usability testing are simply the first two rows of the six.